**Q: Procurement routed all our Claude usage through AWS. Can someone spell out which models I get for the advisor there?**

Claude Platform on AWS lists 15 models for the advisor, the feature in which an executor model doing the task consults a more capable advisor model mid-generation. By family, they are:

- Haiku: Claude Haiku 4.5 and 5.5
- Sonnet: Claude Sonnet 4.6, 5, 5.5 and 5.6
- Opus: Claude Opus 4.6, 4.7, 4.8, 5, 5.5 and 5.6
- Fable: Claude Fable 5, 5.1 and 5.2

That one list covers both the Messages API and Claude Managed Agents on AWS, and the advisor is in beta on each. On the Messages API, the executor and advisor must also form a valid pair, or the request returns a `400 invalid_request_error`.